**Testing Sign in with Claude: the browser lands on an error page and never returns to my redirect URI. What causes that?**

Two problems with a standard authorization request produce an error page with no redirect when signing in with Claude, which is in beta.

The first is a missing or invalid parameter in the request. Fix the request in your code.

The second is asking for a scope, such as `email` or `profile`, that isn't allowed for your app. Either turn the scope on from the app's **Permissions** tab, or remove it from the request. Check both the parameters and the requested scopes, since either cause leads to an error page without a redirect.